**A Claude Code skill with hooks has lost its tool pre-approval**

Suppose a personal or project skill declares both `hooks` and `allowed-tools` in its frontmatter, yet its tools are not pre-approved. An organization policy may be responsible: locking hooks to plugins removes the pre-approval from such skills, apart from some exempt ones. Start the diagnosis with `/status` inside a Claude Code session and look for `Enterprise managed settings`. When that shows up, the question for the administrator is whether the managed setting `strictPluginOnlyCustomization` includes `hooks`.